**Q: Before I commit to the Freeform exercise in the agent-sdk-workshop, what will I have to do myself?**

Three jobs fall to you in the Freeform breakout of Anthropic's agent-sdk-workshop:

1. Pick your tool categories (for example `knowledge` or `code`) and your sub-agents (for example `verifier` or `writer`).
2. Write the system prompt from scratch, since `config.py` starts with an empty one.
3. Provide mock data, either by copying it from another breakout or by writing your own.

The tradeoff is more freedom for more work. The workshop's other breakouts come with tools selected, a prompt written and mock data supplied, while Freeform leaves all three open so that the agent can fit your own use case.